**`claude ultrareview` started refusing in my script. What changed, and how do I fix it?**

Claude Code 2.1.309 changed `claude ultrareview` to require workspace trust. On a terminal it asks you; anywhere else it refuses.

Scripts have two ways through. The first is to pass `--trust-workspace`. The flag takes no value, so a PR number or base branch has to go before it:

```bash
claude ultrareview main --trust-workspace
```

Here `main` stands for your base branch. The second way is to set an environment variable:

```bash
CLAUDE_CODE_DISABLE_ULTRAREVIEW_TRUST_CHECK=1 claude ultrareview
```